If your application forwards a customer's words in a `user.message` event on Claude Managed Agents (beta), the server's evaluation of tool calls regards those words as coming from you. The description in a `user.define_outcome` event carries the same weight. Text returned by previous tool calls can be read too, and it may sway the decision on a subsequent call. These behaviors belong to the `auto` permission policy. Setting `always_ask`, which holds calls for approval, is the alternative for tools that such text alone should not trigger.